**Windows `command` paths for Go MCP servers**

The `command` value in `claude_desktop_config.json`, which tells Claude for Desktop which compiled Go binary to launch as a Model Context Protocol (MCP) server, follows two extra rules on Windows. The absolute path must be written with double backslashes (`\\`) or forward slashes (`/`), and the file name must include the `.exe` extension.

```json
{
  "mcpServers": {
    "weather": {
      "command": "C:\\ABSOLUTE\\PATH\\TO\\PARENT\\FOLDER\\weather\\weather.exe"
    }
  }
}
```